**`onAuthorized` (Zoom Apps SDK)**

`onAuthorized` is the Zoom Apps SDK authorization event, fired when In-Client OAuth authorization has completed. Its event object provides `code` and `state`. The app then sends the code to its backend, where the token exchange takes place. As with other SDK events, `onAuthorized` must be listed in `capabilities`, and the listener is registered after `zoomSdk.config()` succeeds.

```javascript
zoomSdk.addEventListener('onAuthorized', (event) => {
  const { code, state } = event;
  // Send code to backend for token exchange
});
```